# Reference note: which paths trigger Claude Code's mounted drive prompt

On macOS, Linux, and WSL, Claude Code flags a recursive `rm`, or an `rm` with a `/*` target, when the target matches one of a fixed list of mounted drive path shapes. Matching goes by depth: every placeholder in angle brackets stands for exactly one path segment.

| Base | Shapes that match |
| :- | :- |
| `/media` | `/media/<user>`, `/media/<user>/<drive>`, `/media/<user>/<drive>/<name>` |
| `/run/media` | `/run/media`, `/run/media/<user>`, `/run/media/<user>/<drive>`, `/run/media/<user>/<drive>/<name>` |
| `/mnt` | `/mnt/<name>`, and `/mnt/<letter>/<name>` under a one-letter mount |
| `/Volumes` | `/Volumes/<drive>`, `/Volumes/<drive>/<name>` |
| `/System/Volumes` | `/System/Volumes`, `/System/Volumes/<volume>`, `/System/Volumes/<volume>/<name>` |

## Reading the table

The `/mnt` row depends on the mount's name. `/mnt/data` matches as `/mnt/<name>`. The second level is listed only for a one-letter mount such as WSL's `/mnt/c`, which is why `/mnt/c/Users` matches.

The two media rows carry a user segment ahead of the drive. `/media/alex` matches as `/media/<user>`, and `/run/media/alex/USB/build` matches the longest `/run/media` shape.

## The bases themselves

`/run/media` and `/System/Volumes` are in the list as shapes of their own. `/Volumes`, `/media`, and `/mnt` are not. Those three are direct children of the filesystem root, which makes them critical paths, the directories Claude Code protects from `rm` and `rmdir`. An `rm` on any of them, recursive or not, shows `Dangerous rm operation on critical path: <path>` instead of `Dangerous rm operation on mounted drive path: <path>`.